Failed attempts on the Claude API are not free. If a team moves a job to a Claude model with a lower token rate and that model does not finish the work, the team pays for the wasted tokens, pays again for the retry, and absorbs the downstream consequences of the failure. Those three charges can make the low-rate model the more expensive one. The measure that captures them is cost per completed task, which is the unit in which Claude API spend is optimized.